**Two similar workspace settings, one refused**

Two `ant` CLI variables look alike, and only the one with `GOOGLE_CLOUD` in its name suits Claude Models on Google Cloud (Anthropic managed). `ANTHROPIC_GOOGLE_CLOUD_WORKSPACE_ID`, or its flag `--google-cloud-workspace-id`, supplies the workspace correctly. The shorter form adds a request header that the platform won't accept. Before running `ant` against this platform, check scripts and shell profiles, remove `--workspace-id` from commands, and unset `ANTHROPIC_WORKSPACE_ID`.